Nine tool names appear together on one Claude marketplace page: `compose`, `get_project_status`, `video_comments_read`, `video_share_page`, `video_edits_apply`, `video_edits_auto`, `video_edits_list`, `video_edits_open_panel` and `video_edits_wait`. All of them come from a single video-editing connector, HyperFrames by HeyGen, which is meant for editing videos and building motion effects, hooks and captions with Claude.